`SessionStore.list_session_summaries()` is an optional protocol method that version 0.1.65 of the Claude Agent SDK for Python added together with the `fold_session_summary()` helper, for O(1)-per-session list views. A `SessionStore` is an adapter that holds session transcripts. Stores that maintain append-time summary sidecars could then serve `list_sessions_from_store()` without loading full transcripts, which reduced round-trips from N to 1 for N sessions.